# Q&A: The use-case-triage skill in the ai-governance-legal plugin (claude-for-legal)

**What does the use-case-triage skill in Anthropic's claude-for-legal repo actually do?**

It sorts a proposed AI use case into one of three classes: approved, conditional or not approved. The skill belongs to the ai-governance-legal plugin in Anthropic's claude-for-legal GitHub repository, and it measures the proposal against the team's use case registry, which lives in the practice profile. Besides the classification, it produces the conditions that must be met and the next steps. It also flags cross-plugin handoffs to privacy counsel or product counsel. The plugin's README says that every output is a draft for attorney review and not a legal conclusion.

**I'm new to this plugin. How do I start a triage, and do I have to go one proposal at a time?**

Type `/ai-governance-legal:use-case-triage` and follow it with a description of the use case. The ai-governance-legal skill file gives this example:

```
/ai-governance-legal:use-case-triage "Sales team wants to score leads with AI automatically"
```

You are not limited to one proposal, because passing "batch" as the argument triages a list. The skill is also meant to be used when someone asks in plain words, with requests such as "triage this use case", "can we use AI for X", "is this approved" and "what do we need to do to use AI for X".

**Why would a legal team need a skill for this? People usually just stop me in the corridor and ask.**

That corridor exchange is the thing it targets. The ai-governance-legal use-case-triage skill states its purpose as stopping the hallway conversation that starts with "can we just use AI for this?" It aims to replace that with a fast, calibrated answer drawn from the team's use case registry. Where the answer comes out conditional, the skill aims to make the conditions concrete and the next step obvious.

**So once triage has run, the full analysis of the use case is done, correct?**

No. The use-case-triage skill in the ai-governance-legal plugin calls itself "a gateway, not a destination." Its job has three parts: classify the proposal, flag what is required and route it onward. The deep work is left to a different skill, aia-generation (AIA stands for AI impact assessment). A triage result tells you where a use case stands and where it goes next, and like all of the plugin's output it is a draft for a lawyer to review.

**My understanding is that Claude triages against our company's own decisions and not against general AI ethics. Is that right?**

Yes. The ai-governance-legal use-case-triage skill tells Claude to read the practice profile before triaging. That file is `~/.claude/plugins/config/claude-for-legal/ai-governance-legal/CLAUDE.md`. The use case registry and the red lines in it are treated as authoritative, on the reasoning that "Generic AI ethics reasoning is not a substitute for what this company has actually decided." Claude is also told to confirm that the registry is populated. If it is not, the instruction is to stop and direct the user to setup.

**Steps and outputs of a triage run?**

After reading the practice profile, the ai-governance-legal use-case-triage skill clarifies the use case if the description is vague. It then runs three steps in order: registry lookup, red line check, classification. The output covers the classification, the reasoning, a conditions table when the result is conditional, the governance tier and any cross-plugin handoffs. One last step applies when the use case was not already in the registry: the skill proposes a registry update.

**I installed the plugin but never filled in our profile. What happens if I try to triage something anyway?**

When the ai-governance-legal practice profile, the plugin's CLAUDE.md file, still contains `[PLACEHOLDER]`, the use-case-triage skill tells Claude to point out that the profile is unconfigured and offer two choices. One is to run `/ai-governance-legal:cold-start-interview`, described as taking 2 minutes, which configures the profile so that the triage is tailored to your practice. The other is to say "provisional", which triages against generic defaults. In that case every output is tagged `[PROVISIONAL — configure your profile for tailored output]`, so you can see what the skill does before committing.

**If I say "provisional", it still matches my proposal to some stock registry entry, doesn't it?**

It does not. Provisional mode in the ai-governance-legal use-case-triage skill runs with no registry, so the proposal is classified by general AI governance principles instead of being matched to a registered entry. The other generic defaults are middle risk appetite, lawyer role and US jurisdiction. The reviewer note and every finding block carry a `[PROVISIONAL]` tag. The output closes by saying that this was a generic run against default assumptions, and it recommends `/ai-governance-legal:cold-start-interview` for output calibrated to your registry, jurisdiction and risk appetite.

**We've had a use case approved for the markets in our profile, and now the business wants it in a new country. I assume the approval doesn't just carry over?**

That assumption is correct. The ai-governance-legal use-case-triage skill applies the registry, red lines and governance tiers configured for the regulatory footprint in your practice profile. It notes that AI rules vary materially by jurisdiction, so something APPROVED in one footprint may be CONDITIONAL or prohibited in another. When a deployment touches a jurisdiction outside the configured footprint, Claude is told to surface that and re-triage. It is told not to extend the earlier result by analogy.

**I'm in-house. Will triage keep asking me which matter I'm working on?**

Not by default. The ai-governance-legal use-case-triage skill checks `## Matter workspaces` in the practice-level CLAUDE.md, and for in-house users `Enabled` defaults to `✗`. With that setting the skill uses practice-level context and the matter machinery stays invisible. The question comes up only if workspaces are enabled and no matter is active. Claude is then told to ask which matter the request is for, and you either run `/ai-governance-legal:matter-workspace switch <slug>` or say `practice-level`.

**With a matter active, where does the triage output land, and can Claude look into other matters' folders?**

Outputs go to the matter folder, `~/.claude/plugins/config/claude-for-legal/ai-governance-legal/matters/<matter-slug>/`. The ai-governance-legal use-case-triage skill also loads the active matter's `matter.md`, which supplies matter-specific context and overrides. On the second point, the skill tells Claude never to read another matter's files unless `Cross-matter context` is `on`. All of this applies only when matter workspaces are enabled in the practice profile, which is not the default for in-house users.

**All I was told is "we want to use AI for HR stuff." What will the triage skill want to know before it classifies that?**

Step 1 of the ai-governance-legal use-case-triage skill is to understand the use case, and a vague description prompts five questions:

1. What is the AI doing: generating content, making a decision, surfacing recommendations or automating a task?
2. Who or what does it act on: employees, customers, third parties or internal data only?
3. Does a human review the output before anything happens, or is it automated?
4. Which vendor or tool is proposed?
5. Is it internal-only, or does it touch customers or other external parties?

The instruction is to get specific enough to classify accurately and not let a vague proposal go untriaged.